How often do people turn down the questions that a connected inventory server asks? Noor, a product analyst at a retailer, wants counts of yes, no and abandoned, per server, and has been reading transcripts by hand.

The retailer's agent is written with the Claude Agent SDK for TypeScript, which has a hook event named `ElicitationResult`. A callback for it receives an `ElicitationResultHookInput` with two required fields: `mcp_server_name`, which names the MCP server, and `action`, which is `"accept"`, `"decline"` or `"cancel"`. These give her the tally directly:

```typescript
const counts: Record<string, number> = {};

function tally(input: ElicitationResultHookInput) {
  const key = `${input.mcp_server_name}:${input.action}`;
  counts[key] = (counts[key] ?? 0) + 1;
}
```

Three optional fields can add detail: `elicitation_id`, `mode` (`"form"` or `"url"`) and `content`, typed `Record<string, unknown>`.